**The `status` object on a compliance review case**

`status` on a case from the Claude API's beta List Review Cases endpoint (`GET /v1/compliance/review/cases`) is an object whose `type` is `open` or `closed`. A closed case never reopens, and it carries a `reason` that does not change afterwards. The reason's type is `responded` (Anthropic recorded a response), `window_ended` (the time to respond ran out with no response) or `ended_by_anthropic` (Anthropic ended the case before that time was over). New reason values can appear, so accept unknown ones.

```json
"status": { "type": "closed", "reason": { "type": "responded" } }
```